**`content` and `path` as update fields**

`content` and `path` are the two things that the update call can change on a memory in a Claude Managed Agents memory store (beta). Sending `content` changes the text, sending `path` renames the memory, and one request may carry both. This Python SDK example supplies `path` alone, which moves the memory `mem` in the store `store` to an archive location:

```python
client.beta.memory_stores.memories.update(
    mem.id,
    memory_store_id=store.id,
    path="/archive/2026_q1_formatting.md",
)
```